Your company's cloud provider determines which client you need from Anthropic's beta Rust SDK. Amazon Bedrock calls for the Cargo feature `bedrock`, and Claude Platform on AWS calls for `aws`. Claude Models on Google Cloud needs `vertex` when Google manages it and `google-cloud` when Anthropic does, while Microsoft Foundry needs `foundry`. A Cargo feature is an optional crate part enabled by name. Once yours is on, import the matching module from `anthropic::platforms`, as in this Foundry example:

```bash
cargo add anthropic --features foundry
```

```rust
use anthropic::platforms::foundry;
```